# Exercise: Write a Launch Script and Client for Claude on Google Cloud in Java

**Task.** A batch job uses the Anthropic Java SDK with Claude Models on Google Cloud (Google managed). Provide the Gradle dependencies, the environment and the client construction, with the more verbose logging level enabled. Then state what changes for the Anthropic managed offering.

**Solution, part 1.** The Google managed offering uses `VertexBackend`. Its artifact joins the base dependency, at the same version, and does not replace it.

```kotlin
implementation("com.anthropic:anthropic-java:3.27.0")
implementation("com.anthropic:anthropic-java-vertex:3.27.0")
```

`VertexBackend.fromEnv()` reads two variables and authenticates with Application Default Credentials. `ANTHROPIC_LOG` controls SDK logging, where `info` enables it and `debug` says more.

```bash
export CLOUD_ML_REGION="<your-region>"
export ANTHROPIC_VERTEX_PROJECT_ID="<your-project>"
export ANTHROPIC_LOG=debug
```

The backend reaches the client through `.backend()` on the builder:

```java
AnthropicClient client = AnthropicOkHttpClient.builder()
    .backend(VertexBackend.fromEnv())
    .build();
```

**Solution, part 2.** Claude Models on Google Cloud (Anthropic managed) has its own backend, which is in beta. Three things differ:

- The add-on becomes `com.anthropic:anthropic-java-google-cloud`.
- The argument to `.backend()` becomes `GoogleCloudBackend.fromEnv()`.
- The variables become `ANTHROPIC_GOOGLE_CLOUD_WORKSPACE_ID` and `ANTHROPIC_GOOGLE_CLOUD_PROJECT`.

Application Default Credentials still apply, and `anthropic-java` stays in the build.

**Grading remark.** Answers that use `VertexBackend.builder()` or `GoogleCloudBackend.builder()` in place of `fromEnv()` are also valid, since both classes provide both methods.